**Diagnosing a widget that cannot parse its tool result**

When an MCP host such as Claude Desktop receives a tool result above its size cap, it replaces that result with a file-pointer string. One visible sign is a chat widget reporting a JSON parse error on `content[0].text`. A developer who sees that error should suspect result size, which is the likely cause rather than a certain one. The pairing of symptom and cause appears in `payload-budgeting.md`, a reference file shipped with the `build-mcp-app` skill in the mcp-server-dev plugin of anthropics/claude-plugins-official.